The Claude Security plugin's report spec has any report with more than twenty findings written in batches. The first Write to CLAUDE-SECURITY-RESULTS.md holds the opening paragraph, the Coverage section, the first twenty findings and What was verified. Each further twenty findings are added with Edit, inserted above this heading:

```markdown
## What was verified
```

The reason is that one call holding every finding can exceed the model's output limit, and a Write cut off at that limit is refused whole.